Setting up a data pipeline for a hospital supplier, an integration engineer needs the exact names of the calls that return how much AI the staff used and what it cost. He has heard that there are several, but he does not know how many or what they are called.

The Claude Enterprise Analytics API has four endpoints for token usage and USD cost, in public beta as of May 7, 2026:

```
user_usage_report
user_cost_report
usage_report
cost_report
```

Two names carry the `user_` prefix and two do not, and each pair has one usage report and one cost report. The engineer can build his pipeline against these four names, provided his company is a Claude Enterprise organization. The beta is for organizations on consumption plans, and for seat-based plans the cost data only covers extra usage.